**Q: I'm new to this. Which tools does an AI agent get from the Autodesk Product Help MCP Server, and what are they called exactly?**

There are two. The Autodesk Product Help MCP Server, which underlies the Autodesk Product Help plugin on the Claude marketplace, provides these tools:

- `get_available_products`
- `search_help_content`

Both names are written in lowercase with underscores. They belong to a server that the marketplace listing describes as a secure, read-only interface to Autodesk's official product documentation, one that covers 110+ products and allows AI tools to search, navigate and retrieve Autodesk help content.